# Questions about calls that disappear from a Managed Agents tool loop

Anthropic's reference custom tool loop for Claude Managed Agents (TypeScript, `@anthropic-ai/sdk` 1.19.0 or later, beta namespace) keeps a map of tool calls and starts one task for each step a call needs. Several events end that work.

**My approval prompt closed before I answered. What happened?**
Its step stopped being needed, for instance because another client answered first. Every task is stored under its step name plus the call ID and owns an `AbortController`, and the loop aborts tasks whose step has gone. Your tool runner `callTool` and your prompt `approvedByUser` receive the `AbortSignal` and should stop when it aborts. This one-task-per-step design is also what lets calls be answered side by side.

**How does the loop know a call has finished?**
A result event closes it. The loop reads the call ID from `custom_tool_use_id` on `user.custom_tool_result`, from `tool_use_id` on `agent.tool_result`, and from `mcp_tool_use_id` on `agent.mcp_tool_result`.

**A subagent's call vanished with no result event. Is that a bug?**
No. When the server closes a subagent's call, the stream may show nothing but the thread's status. The loop removes all calls with the matching `session_thread_id` on `session.thread_status_terminated`, and on `session.thread_status_idle` unless `stop_reason.type` is `requires_action`.

```typescript
function dropThread(threadId: string) {
  for (const call of calls.values()) {
    if (call.session_thread_id === threadId) calls.delete(call.id);
  }
}
```

**Which events empty the whole map?**
`session.status_terminated`, `session.deleted`, and a `session.status_idle` whose `stop_reason.type` is not `requires_action`. That last event also sets `done`, the flag that marks the turn as over and ends the loop. An idle event with `requires_action` leaves the calls in place, and `session.status_running`, `user.message` and `user.define_outcome` set `done` back to false.